**Can Claude Cowork draft briefs automatically each morning when new notes appear, even with my laptop shut?**

It can run on a schedule, but not with the laptop asleep. A scheduled task that uses a folder on your computer needs the computer on and awake with the Claude desktop app open. Create the task by opening Scheduled in the sidebar or by asking Claude:

```
Set up a scheduled task for weekdays at 9 am: check Campaigns for new strategy-notes files and run /campaign-brief on each one, writing the brief and kickoff deck to a subfolder named for the campaign.
```

Here `/campaign-brief` is a custom skill you save beforehand from your own campaign-brief work.